**`data/` as the state of MCP tunnel setup**

`data/` stores the tunnel ID and CA for a programmatic-access MCP tunnel on Claude Platform (research preview), and `setup init` is idempotent over it. A repeat run reuses both stored items and never creates a second tunnel. Only an empty `data/` or a changed `TUNNEL_ID` causes a new CA to be generated and registered. At that point the cap of two active certificates applies, so if both slots are filled, revoke one in the Claude Console before running setup.